A private tutor spends much of each session deciding what a student should do next, based on what they wrote down and which questions they missed. He is curious whether study software aims to make that call itself.

Marc Provost, Chief Product Officer at Notability, has that as a longer-term vision: a fully agentic version of Notability Learn, the app's Claude-powered study layer. In his words, "We want to look at notes and previous quizzes to generate the most personalized next step, whether it's a visualization to better explain a specific concept, a burst quiz to go over weaknesses, a quick two-minute explainer to review something on the go."

The inputs would be the student's notes and earlier quizzes, and the output a chosen next activity. Provost presents this as a goal for Learn rather than a shipped feature.